**Inspecting small page details with the Claude beta Messages API**

Small icons, buttons or text on a web page can call for a closer look. For that purpose the browser toolset in the Claude beta Messages API includes a tool that crops a screenshot to a chosen viewport region and returns it scaled up. That tool is `zoom`, and the object describing its input is named `BetaBrowserZoomInput`.

```
BetaBrowserZoomInput
  region: array of number
  tab_id: optional string or null
```